A property management firm uses Claude Managed Agents through Claude Platform on AWS. Every Monday, an agent is supposed to compile a digest of open maintenance tickets. The developer set up a small always-on server whose only job is a timer script that kicks off the agent, and twice it has died unnoticed.

The feature to look at is scheduled deployments in Claude Managed Agents. As of October 14, 2026, scheduled deployments are available on Claude Platform on AWS, the platform this firm already uses. The developer does not have to leave Claude Platform on AWS to use them, and can evaluate a scheduled deployment as the replacement for the homemade timer. Any internal note saying that scheduled deployments are missing from Claude Platform on AWS describes the state before that date.